**A code path that rarely ran before**

If an application supplies both server tools and client tools, its loop may seldom have met a Claude Opus 5.5 response that called the two kinds together. Such responses are more frequent with Claude Opus 5.6. No API error need appear for the change to matter, which is why reviewing the tool loop's handling of server and client calls in the same response belongs on the migration checklist.